**Q: Testing the healthcare contracts engine. How do I keep test runs away from my real data?**

Set the `CLAUDE_HEALTHCARE_DATA` environment variable to a scratch directory. The contracts `verify` skill in anthropics/healthcare says never to drive tests against the live database, which sits at `~/.claude/data/healthcare/documents/data.sqlite` and is shared across checkouts.

The variable must name the parent directory, because the documents server (the plugin's local MCP server) appends `documents/` to whatever path it is given. With a scratch path such as `/tmp/scratch`, a throwaway run from the contracts skill's directory looks like this, and the server uses `/tmp/scratch/documents/`:

```
CLAUDE_HEALTHCARE_DATA=/tmp/scratch node ../../servers/documents/src/index.mjs
```